**Plugin hooks and the organization-wide off switch**

A plugin's hooks stop running when the plugin stops loading because a Claude Team or Enterprise organization turned plugins and skills off under Policy in Organization settings. The plugin's availability setting makes no difference here. Owners can set each plugin to hidden, available for members to install, installed for everyone, or required, and even a plugin set to Required loses its hooks once it no longer loads.